The Claude Tag API, which changes and audits settings for Claude Tag (Claude acting as a teammate in Slack), has beta status. Access is limited by organization type: only Claude Enterprise organizations can use it. A developer planning to script Slack channel or workspace settings for Claude should therefore confirm first that the organization is on Claude Enterprise.